**Reports as evidence: how a lead treats subagent output**

A multiagent session in Claude Managed Agents (beta) lets a coordinator, or lead, hand tasks to specialist agents in separate threads. Only each specialist's report returns to the lead, and a well-written `system` prompt says what to do with it.

In a code-review team, the lead treats a reviewer's finding as a claim to be tested. Its prompt reads, in part: "Merge and de-duplicate the reviewers' findings, check each against the code before acting on it, fix, and have Test writer re-run. Keep design decisions and the final summary for yourself." The same prompt sets the scale of review. Three reviewer threads are the normal case, and a change with more files than three reviewers can cover triggers a workflow run, the mechanism for work with many pieces, which assigns every file to a concurrency reviewer.

The test writer's instructions support this division. Given a module path, a behavior to pin down and a test command, it writes focused tests, runs them, and returns pass/fail, the relevant output and the paths of the files it added. When the code under test looks wrong, its prompt tells it to report that and leave non-test code alone.

A document pipeline places checking in a specialist. A fast extractor, on Claude Haiku 5.5 for example, emits one JSON file per input document, and a verifier checks each against its source. The lead applies the corrections and writes the final table to `/mnt/session/outputs/`.

This pattern does not extend to an agent that answers one question at a time, such as a support agent. That agent works out each answer itself without a roster of checkers, because each extra pass multiplies the cost of every answer, unless the user explicitly asks for a checker.